**How to turn on automatic prompt caching in the Claude Python SDK**

Prompt caching reuses an already processed prompt prefix across requests. The Messages API does not cache unless you opt in with `cache_control`, which can go at the top level of the request or on individual blocks. The top-level form is called automatic caching, and it needs one field:

```python
client = anthropic.Anthropic()

response = client.messages.create(
    model="claude-opus-5-6",
    max_tokens=1024,
    cache_control={"type": "ephemeral"},
    system="You are an AI assistant tasked with analyzing literary works.",
    messages=[
        {"role": "user", "content": "Analyze the major themes in 'Pride and Prejudice'."}
    ],
)
print(response.usage.model_dump_json())
```

1. Pass `cache_control={"type": "ephemeral"}` next to `model` and `max_tokens`, as a direct argument of `client.messages.create`.
2. Let the system choose the cache breakpoint, the point where the cached prefix ends. It goes on the last cacheable block, and all content up to and including that block is cached.
3. Send later requests with the same prefix. Cached content is reused without further work on your side, and the breakpoint advances as the message history lengthens.
4. Print `response.usage.model_dump_json()` to see the token usage of the call.

An entry lasts 5 minutes by default. Every use of the cached content refreshes it at no additional cost, so a conversation with frequent turns keeps its entry alive. If the gaps between requests are longer than that, a 1-hour cache duration is offered at additional cost.

If you use Managed Agents rather than the Messages API, none of these steps apply, because caching there is always on.